A developer who wants PINs from their own system rather than PINs generated by Zoom can supply one when constructing a `ZoomCobrowse` instance in the Zoom Cobrowse SDK. The options set `enabled: true` and put the custom value in `pin`, in place of the placeholder `'YOUR_CUSTOM_PIN'`, both inside a `byop` object. That key is short for Bring Your Own PIN (BYOP), the feature's name in the Zoom plugin's Cobrowse SDK features reference.

```javascript
const cobrowse = new ZoomCobrowse({
  sdkKey: SDK_KEY,
  token: token,
  byop: { enabled: true, pin: 'YOUR_CUSTOM_PIN' }
});
```